**Q: I assumed Zoom's `group:master` unlocks more endpoints than `group:write:admin`. Is that so?**

It isn't. In the Zoom plugin's classic OAuth scopes reference (anthropics/knowledge-work-plugins repository), both scopes list the same 21 APIs. The difference is the target: `group:master` is for a sub account's groups.

Eight of the 21 are the read APIs that `group:read:admin` also has, covering groups, members, admins, channels and settings. The other thirteen make changes:

- creating, updating and deleting a group
- adding, updating and deleting group members
- adding and deleting group admins
- updating a group's settings, locked settings and webinar registration settings
- uploading and deleting Virtual Background files

`group:write:admin` is described as "View and manage groups", and `group:master` as "View and manage sub account's groups".